Estimating spend from the agent's own model alone misses part of the bill once a Claude Managed Agents (beta) agent asks another model for guidance. With an agent on `claude-sonnet-5` consulting `claude-opus-5-6`, the guidance tokens are charged at `claude-opus-5-6` rates, and a session budget is drawn down at the `claude-opus-5-6` list price for them. To check the amounts, look at the session's usage totals or at the usage on the consultation's own thread. These charges are advisor consultations, which Amazon Bedrock doesn't support.